**Can an archived personal key be reactivated after a rehire?**

*An intern left in August and we removed her from our Claude Platform organization. She's back now, and her old scripts still hold the personal API key from the summer. Once she accepts the invite, can we switch that key back on?*

No. When a user is removed from a Claude Platform organization, their personal keys are archived, and archived keys are not restored. Accepting a new invitation returns her to the organization but leaves the summer key archived. She needs to create a new personal key and put it into her scripts in place of the old value. The same holds for every personal key she had before the removal.